**Q: What should I actually ask Claude Code to do when testing low, default and max effort? Should the harder level get a harder task?**

No. Every run gets exactly the same prompt, pasted unchanged into a fresh session. A small CSV-to-JSON script works well, and it is boring on purpose so that the effort levels (how much work the model puts in) have room to differ. Use this text:

```
Write a script that converts a CSV file to JSON. Save it as csv_to_json.py in this folder. Test it on this CSV, saved as sample.csv:
name,team,start_date
Priya,Payments,2024-03-18
Marcus,Platform,2023-11-02
Lena,Support,2025-01-27
```

Each run happens in its own empty folder, so you end up with three copies of `csv_to_json.py` to compare, each tested against a `sample.csv` with the columns name, team and start_date.